**Opening Claude Desktop while the bootstrap server is unreachable**

Lena, a marketing analyst, opens Claude Desktop on Monday morning and can't get past sign-in. Her IT team says that the company's settings service is down, and she worries about whether her projects will still show up.

Her company delivers its configuration through a bootstrap server, an HTTPS endpoint that returns each user's settings as JSON. When that server is unreachable at launch, the user stays in the degraded sign-in state until the server recovers. The exception is a device that can use its own inference connection, meaning a connection to the inference provider set in the device's own configuration.

On Claude Desktop 3.6556.1 or later, the tasks, Code sessions, projects, and scheduled tasks already on Lena's device stay listed while the server is down.